**The five effort levels of Claude Opus 5**

Effort became the primary control for steering Claude Opus 5 when the model was released on July 24, 2026. Claude Opus 5 supported the whole ladder of levels:

```
low, medium, high, xhigh, max
```

The highest of them, `max`, is intended for capability-critical work. One restriction applies near the top: Claude Opus 5 allows thinking to be disabled only at `high` or below.